Plugins for Claude can be attached to all of Slack, to one Slack workspace, or to a single Slack channel by an admin or a member. Anyone trying to stop a plugin completely has to clear such attachments in claude.ai. The manual step is needed because these spots can escape a sweep that lists Claude Tag Bundles and reads each one's plugins using the Claude Tag API, a beta for Claude Enterprise organizations.